**What a refused save leaves behind**

A refused save on the Security posture page in claude.ai, when caused by a comment hidden from the organization or a comment that could not be loaded, leaves the attestation as it was. The Activity Feed records no activity for the refused save. Both points hold for each of the two comment-related messages, and they hold whether the member was selecting another value or renewing the attestation with the same value.